**An exported variable that beats the `.env` file**

To stop idle sessions from losing `/workspace` when sandboxes start after a self-hosted Claude Managed Agents restore, workspace retention is changed to `0` in the files of the release being started, adding the line where it's missing. Record any usual value you had set before changing it. A value exported in a terminal wins over `.env`, so it is the one to record, and it must be unset in the terminal used to start the server. The variable is `CMA_SANDBOX_WORKSPACE_KEEP`; on Kubernetes, each sandbox values file uses `dispatcher.retentionDays`.